**Runbook: swapping a repository token on a Claude Managed Agents session with the Java SDK**

*Use when:* a GitHub repository is already mounted on a Managed Agents session as a session resource, and the token it was mounted with has to be replaced. The Anthropic Java SDK handles this as an update to that resource, through the beta call `client.beta().sessions().resources().update(...)`.

*You need:* a `client`, the `session` object and the new GitHub token.

**Step 1. Look up the resource ID.** The update targets the resource, which has an ID separate from the session's. Listing the session's resources returns the entries under `.data()`. Calling `.asGitHubRepository()` on an entry reads it as a GitHub repository, and `.id()` then yields the value you need.

```java
var listed = client.beta().sessions().resources().list(session.id());
var repoResourceId = listed.data().get(0).asGitHubRepository().id();
```

The index `0` picks the first entry. On a session with more than one resource, confirm that this entry is the repository you intend to change.

**Step 2. Send the new token.**

```java
import com.anthropic.models.beta.sessions.resources.ResourceUpdateParams;

client.beta().sessions().resources().update(repoResourceId, ResourceUpdateParams.builder()
    .sessionId(session.id())
    .authorizationToken("ghp_your_new_github_token")
    .build());
```

**Check before running.** Two IDs are in play, and they go to different places. The resource ID from step 1 is the first argument of `update`. The session ID travels inside `ResourceUpdateParams` via `.sessionId(...)`, next to the fresh `.authorizationToken(...)`. The import for that class ends in `sessions.resources.ResourceUpdateParams`, one package below the session classes.